**Inline carousel constraints for MCP Apps**

The inline carousel, which shows MCP App items side by side in a Claude conversation, has these constraints:

- 3-8 items for scannability
- Each card has an image, a title, up to 3 lines of metadata, and an optional CTA (call to action)
- 1 optional CTA per card
- Consistent card dimensions within a carousel
- Consistent visual hierarchy across cards